Base64-encoded content blocks were the required way to send images in a Claude API request, according to a reference answer in the Claude Cookbook's retrieval augmented generation (RAG) guide (July 2, 2024). The blocks went inside the `messages` array, and image files were not uploaded directly to the API. The supported formats were JPEG, PNG, GIF and WebP. This reflects the Claude API as described at that date.